**`SubagentStopHookInput` and the `SubagentStop` input fields**

`SubagentStopHookInput` is a TypeScript type exported by `@anthropic-ai/claude-agent-sdk`. In a Claude Agent SDK hook callback for `SubagentStop`, the event for a subagent finishing, casting the input to this type gives access to the subagent-specific fields. Those include `agent_id` (the subagent's ID), `agent_transcript_path` (the path of its transcript) and `stop_hook_active`.

```typescript
import { HookCallback, SubagentStopHookInput } from "@anthropic-ai/claude-agent-sdk";

const subagentTracker: HookCallback = async (input, toolUseID, { signal }) => {
  const subInput = input as SubagentStopHookInput;
  console.log(`[SUBAGENT] Completed: ${subInput.agent_id}`);
  console.log(`  Transcript: ${subInput.agent_transcript_path}`);
  console.log(`  Stop hook active: ${subInput.stop_hook_active}`);
  return {};
};
```